A research-agent product runs long jobs for many customers, each billed through their own Claude access token. Its scheduler ticks often, and the developer wants renewals only when a token is nearly spent, with a manual override.

Anthropic's Python refresh sample for Linked billing (Claude Platform OAuth, beta) has this shape. Its function takes a connection ID, which identifies the record tying a customer's Claude organization to one of your user profiles, and returns the access token and its expiry in Unix seconds:

```python
REFRESH_MARGIN_SECONDS = 600

def refresh_connection(connection_id: str, *, force: bool = False) -> tuple[str, int]:
    tokens = load_tokens(connection_id)  # your secret store
    ...
    if not force and tokens.expires_at - time.time() > REFRESH_MARGIN_SECONDS:
        return tokens.access_token, tokens.expires_at
    ...
```

With more than 10 minutes left, the stored token comes back unchanged. Passing `force=True` refreshes a token that isn't close to expiry. Schedule the call for each customer more often than every 10 minutes so that it always lands inside the margin.